**Checking whether stored context was actually reused**

Kwame administers a logistics company's assistant, which sends Claude a large routing handbook with each question. Timing replies with a stopwatch has not told him whether the handbook is being stored or reused.

The Claude API reports prompt cache activity on every response's `usage` object. Next to `input_tokens` and `output_tokens`, it shows `cache_read_input_tokens` for tokens read from the cache and `cache_creation_input_tokens` for tokens loaded into it. With the Anthropic Python SDK:

```python
print(response.usage.input_tokens)
print(response.usage.output_tokens)
print(getattr(response.usage, "cache_read_input_tokens", "---"))
print(getattr(response.usage, "cache_creation_input_tokens", "---"))
```

In the Claude Cookbook's speculative prompt caching example (May 15, 2025), the cold request without warming showed 22 input tokens, 362 output tokens, 0 cache read tokens and 151629 cache creation tokens.